# How to open the firewall for Claude Desktop on 3P with the Claude API provider

These steps apply to Claude Desktop on third-party (3P) when the configured inference provider is the Claude API. The perimeter firewall is the corporate network control over what a device can reach. Allow HTTPS by hostname (SNI) on port 443; path-level rules aren't required.

1. **Allow the inference host.** Add `api.anthropic.com`. It carries model inference and also the token exchange, renewal, and revocation for browser sign-in.

2. **Check how users authenticate.** With a static key or a credential helper configured, the app doesn't contact `platform.claude.com`. With neither, users sign in through the browser, so allow `platform.claude.com`, the sign-in page. Browser sign-in also needs the other **Sign in with Claude Console** hosts, which the in-app **Egress** list can leave out: `hcaptcha.com`, `*.hcaptcha.com`, `challenges.cloudflare.com`, and, for single sign-on to Claude Console, `api.workos.com`, `auth.workos.com`, and `sso.claude.com`.

3. **Add the update hosts.** While `disableAutoUpdates` is `false`, allow `claude.ai` and `api.anthropic.com` for the update feed (the latter also serves the feed on Linux) and `downloads.claude.ai` for update binaries. Devices that use the standard installer need `downloads.claude.ai` whatever the settings are.

4. **Tell the network team about reconnection checks.** When a local Code session loses its connection to the model inference host, Claude Desktop sends `HEAD` requests to that host. They hold no API key, token, or conversation content. Once the host answers, the app sends **Try again** in the session, at most three times.

Telemetry, non-essential services, and optional features add further hosts. The **Egress** section of the in-app configuration window computes an allowlist from the current settings and can export it as a text file.